**`summaries` key missing from my activity report response**

> Claude Enterprise Analytics API, just moved to version `2026-10-21`. My loop over `summaries` finds nothing. Where did it go?

Activity summaries now come back under `data`. Version `2026-10-21` no longer includes the old names of renamed fields, so `summaries` is absent from the response and your loop should read `data`. The Claude Enterprise Analytics API has one more rename to fix in the same pass. In per-user usage reports and per-user cost reports, the email address moved from `actor.email` to `actor.email_address`, and the old field is gone there as well.